**Briefing: the managed-agents-secure check in Claude Code**

*The announcement.* Anthropic's changelog on claude.com carries an entry titled "Check a Claude Managed Agents agent against our security guide with one command." In its Account type field, the entry lists API.

*The command.* The feature is a command typed into Claude Code:

```
/claude-api managed-agents-secure
```

*What it examines.* Two things are set side by side. One is the settings of an agent built on Claude Managed Agents. The other is the security guide that Anthropic has published. The command compares the first with the second.

*What it returns.* The result is a report. The changelog entry includes an image of the Claude Code terminal showing the managed-agents-secure command together with its report, and that report lists the agent's settings to change.

*In short.* For the API account type, Anthropic announced a Claude Code command, `/claude-api managed-agents-secure`, that takes a Claude Managed Agents agent's settings, compares them with Anthropic's published security guide, and reports which of those settings to change.